**Removing an action your automation can't perform**

Not every browser automation layer can press and hold a mouse button or keep a key down. Claude's browser use tool lets you drop such members from the definition sent to the model, though this is no guarantee that their names never show up in a call, so keep returning an error result for them. The removal is done per member in the `configs` object of the `browser_toolset_20260801` entry, for example `"hold_key": {"enabled": false}`, and likewise for `left_mouse_down` and `left_mouse_up`.